Someone searching Anthropic's Compliance API activity feed (`GET /v1/compliance/activities`) for changes to a user's memory setting needs to look for an identifier that doesn't contain the word "memory". Such changes sit inside `claude_user_settings_updated` activities, the entries for personal settings updates, and they are recorded only if the setting was saved for one organization. That restriction is shared with `past_chat_search_enabled`. The identifier used for the memory setting is `enabled_saffron`.